**Q: I'm tired of blocked merges, so I'm thinking of switching Claude Security's `fail_on` to `confident-high`. My guess is that some real serious bugs could then slip through. Is that right?**

Yes. In the Claude Security GitHub action, `fail_on` chooses which findings fail the job, and `confident-high` fails it only for CRITICAL or HIGH findings of high confidence. You get fewer blocked merges, but a real CRITICAL or HIGH flaw rated at medium or low confidence passes. The opposite trade is `fail_on: medium`, which catches more flaws and blocks more merges. Both ratings, severity and confidence, are assigned by AI agents, and either can change between runs.

```yaml
          fail_on: confident-high
```